After a bad coil of steel turns up, a quality manager needs to know which customers received parts made from it, while the maintenance planner down the hall wants one press's stoppages lined up against its repairs. Two join keys in the Claude for Manufacturing plugin's `data-consolidate` skill serve them, and neither takes the ERP as its reference. The lot or batch number links material, the parts made from it and the customers who received them; the skill's join-keys reference names the MES (manufacturing execution system) or quality export as its source of truth. The asset ID links a machine, its downtime and its maintenance history, and its source of truth is the CMMS (computerized maintenance management system) connector or the maintenance export.